Session renewals on a team scheduling app all start failing with `invalid_client` one afternoon. Nobody deployed new code, though a teammate had been tidying the app's settings. The on-call developer considers forcing every user to log in with Claude again.

A settings check should come first. In signing in with Claude, a Beta Service, `invalid_client` on a refresh can mean a failed client assertion, which is the credential an app sends to authenticate itself. It can also mean that **Offline access** is off on the app's **Permissions** tab.

If the setting is off, turning **Offline access** back on makes refresh tokens that were still valid work again, so those users need no new sign-in. If it's already on, the developer should look at the client assertion.